**My client wants to see how their whole portfolio has drifted, not only the private funds. Am I right that the alts brief isn't the tool for that?**

That's correct. The alts-brief skill in the Claude for Financial Advisors plugin covers the alternatives sleeve specifically, meaning the part of the portfolio held in alternative investments. A full multi-asset-class drift review and rebalance prep belongs to a separate skill in the same plugin, portfolio-rebalance-review, run as `/portfolio-rebalance-review`. Whenever the advisor wants the whole household picture rather than just alts, Claude is told to point to that skill in the brief itself.